A plain clone is the recommended starting point when Claude Code declines to make a worktree from a checkout copied with `cp -al` or laid out by git-new-workdir. What such checkouts have in common is a `.git` folder that either is a link or contains hard links. Refusing them became part of worktree creation in Claude Code 2.1.323.